A C# developer at a ferry operator likes strict parsing: any value outside a fixed list throws an exception, and so does any extra property. He is about to apply that style to the object that tells his booking service how an agent session handles tool calls.

That object is `async_tools` on a Claude Managed Agents (beta) session, named `AsyncTools` in C# and Go and `asyncTools` in Java and PHP. A session created with `{"type": "enabled"}` uses async tools, meaning that the agent can keep working and respond to messages while its tool calls run.

Strict parsing is the wrong choice here. Client code should tolerate a `type` (C#, Go: `Type`) that it doesn't recognize, and likewise an unrecognized field in the object. His service should read the session without failing in either case.